The security-guidance plugin is installed from the official Anthropic marketplace. Run `claude` in your terminal, then paste this command at the Claude Code prompt:

```text
/plugin install security-guidance@claude-plugins-official
```

A panel opens. Select **Install for you (user scope)** so that the plugin loads in every new local session you start on this machine. The message `Plugin is now active.` confirms that the install is done. The desktop app, the VS Code extension, and cloud sessions follow different steps.